A startup COO sees the engineers getting value from AI and wonders how the rest of the staff could too. Nevis, an AI platform for wealth management, uses Claude across both groups internally. Its team uses Claude Code for rapid code generation, refactoring and first-pass reviews of pull requests (PRs). Claude models also power internal meeting intelligence, product spec drafting, customer call preparation and RAG-based search, meaning search that retrieves relevant material for the model to answer from, across documentation and customer call notes. For non-developers, Nevis relies on quasi-no-code tools like n8n, through which its operations team now gets the same Claude APIs that its developers use. Anthropic's case study describes Nevis as an AI-first company internally as well as in its product.